# Vaults in Claude Managed Agents: two kinds of credential

A vault is the credential store of Claude Managed Agents. It holds secrets that Anthropic manages on the developer's behalf, and a session gains access to it through `vault_ids` when the session is created. Every credential in a vault belongs to one of two categories, and the categories differ in what identifies the credential and how it reaches the remote service.

**MCP credentials** have the type `mcp_oauth` or `static_bearer`. MCP (Model Context Protocol) servers expose third-party capabilities such as Linear or GitHub to an agent. An MCP credential is keyed by `mcp_server_url`, and whenever the agent connects to a server at that URL, the token is injected automatically. No other mechanism authenticates an MCP server. For `mcp_oauth`, Anthropic also keeps the token fresh, using the standard OAuth 2.0 `refresh_token` grant.

**Environment variables** have the type `environment_variable`. Their key is `secret_name`, which is the name of the environment variable. Inside the sandbox, the container where the agent's commands run, the variable holds only an opaque placeholder. The real secret is substituted into the outbound request at egress, the point where the request leaves the sandbox.

| Category | Types | Keyed by |
|---|---|---|
| MCP credentials | `mcp_oauth`, `static_bearer` | `mcp_server_url` |
| Environment variables | `environment_variable` | `secret_name` |

Both categories share one rule about secret material. The fields `token`, `access_token`, `refresh_token`, `client_secret` and `secret_value` are write-only. A developer supplies them, and API responses never return them.